**Q: I assumed tool permissions in Claude Managed Agents were a two-way switch, allow or ask, and that MCP tools had their own scheme. Is that right?**

Neither assumption holds. A tool's `permission_policy`, which is its permission policy for execution, is one of three types in a Managed Agents agent object: `BetaManagedAgentsAlwaysAllowPolicy`, `BetaManagedAgentsAlwaysAskPolicy` or `BetaManagedAgentsAutoPolicy`. A switch statement with only two branches will miss the auto policy.

MCP tools have no separate scheme. The same three options apply to tools in the `agent_toolset_20260401` toolset (such as `bash` or `web_search`), to tools listed in an `mcp_toolset` entry, and to custom tools. You'll see these policies in the agent returned by Create Agent (`POST /v1/agents`), a beta endpoint that requires `managed-agents-2026-04-01` in the `anthropic-beta` header.